The developer portal for the Claude plugin directory checks a plugin's files at two points before the directory lists the plugin. The first point is validation, which runs when you select the **Validate** button in the plugin submission form at claude.ai/directory/manage. The second point is the scan, which runs after you submit. Validation therefore happens on your request while you fill in the form, and the scan follows submission.